A dispatch supervisor at a freight company keeps a shift board made with Claude in a pinned browser tab, where it gets lost among thirty other tabs. A friend at a smaller company runs a similar board as an installed app, but the supervisor can't.

The difference can come from the Install as app organization setting (beta), which lets users install Claude artifacts, such as that shift board, as apps. It is on by default on Team plans and off by default on Enterprise plans, and the freight company is on Enterprise.

An Owner or Primary Owner goes to Organization settings > Artifacts, checks that Artifacts itself is on, since Install as app requires it, and then turns on Install as app. The change takes up to about an hour. Organizations with HIPAA-ready configurations or a hybrid deployment can't turn the setting on.